Two departments at a training company ask for Zoom recordings. The course team only wants a playable video and a transcript once each session is over. The analytics team wants to run AI on sessions while they are happening. The engineer handling both requests wonders whether one approach serves them equally.

The meeting-bots guide in the Zoom plugin (anthropics/knowledge-work-plugins) assigns them different paths. For bot-owned audio/video files or real-time AI processing, the correct path is Meeting SDK Linux raw recording. For Zoom-hosted MP4, M4A or transcript files after the meeting ends, it is cloud recording settings plus webhooks plus the recordings REST API.

The analytics team therefore needs the raw-recording bot. The course team is served by cloud recording, since `StartRawRecording()` does not create a finished MP4 by itself and would leave the engineer to persist or post-process the raw media.